The interactive map in Claude on Android displays the locations that Claude suggests, such as restaurants, stores and other destinations. Tapping a location shows more details, and selecting a location opens it in Google Maps for navigation with turn-by-turn directions. A typical request is "Show me hardware stores within five miles on a map." The related location tool, which accesses the device's location, is not available to members of Team or Enterprise plans at this time.